**Q: What values can go in `setting_sources`, and which file does each one mean? Claude Agent SDK, Python.**

The SDK distinguishes three setting sources, which you list in the `setting_sources` option of `ClaudeAgentOptions`:

| Value | File | Purpose |
|---|---|---|
| `"project"` | `.claude/settings.json` | Version-controlled, team-shared settings |
| `"local"` | `.claude/settings.local.json` | Gitignored local settings such as hooks |
| `"user"` | `~/.claude/settings.json` | Global user settings |

Values can be combined. An agent whose hooks are configured in `.claude/settings.local.json` uses `setting_sources=["project", "local"]`. An empty list runs the agent in isolation. Since claude-agent-sdk 0.2, leaving the option unset loads every source, including your personal `~/.claude` settings, so set it explicitly to control what loads.